A skeptical infrastructure director reads a troubleshooting table and asks how anyone knows which entries to trust, and whether the team will keep re-deriving causes it has already found.

The On-Call Kit's example merge-queue reference, in Anthropic's anthropics/oncall-kit repository, addresses both questions. Each row of its correlation table carries provenance: how many times the pattern was seen and the incident IDs, which in this example are fictional. The stuck-head row reads "seen 3×: INC-104, INC-116, INC-126", while the weakly supported rebase-churn row reads "seen 1×, unverified: INC-119". A reader can tell a repeated pattern from a single unconfirmed one.

For known causes, the reference gives one instruction: check `lessons.md` for entries tagged `#merge-queue` before theorizing. Whoever is triaging looks up what earlier incidents recorded under that tag first.